A revenue operations manager at a regional news site starts each morning by checking how the site's ads performed, looking into any deal that has stalled, and adjusting inventory. She already works in Claude for much of the day and would like to handle these jobs by typing a request in ordinary language.

The PubMatic MCP connector, listed in the Claude marketplace, is built for this. It lets users manage campaigns, deals, reporting, and inventory in PubMatic directly from Claude using natural language. She adds it from the listing's "Add to Claude" link and connects her PubMatic account. She can then run reporting, troubleshoot and manage deals, and configure inventory through conversational prompts. The tools she sees depend on her PubMatic account type.